An entry returned by Claude's Rate Limits API (Admin API) describes one rate limit group with three main fields. `group` always has a `type` and an opaque `id` prefixed `rlg_`. `models` names the models involved or is `null`. `limits` holds `{type, value}` pairs, with limiter types such as `requests_per_minute`, `input_tokens_per_minute` and `output_tokens_per_minute`. This example entry is for the batch group:

```json
{
  "id": "rlt_01EyY8kq14eviKJPgepbgBH4",
  "type": "rate_limit",
  "group": { "type": "batch", "id": "rlg_01Wn3pBz6kCg9vHtQ7mLxD5a" },
  "models": null,
  "limits": [{ "type": "enqueued_batch_requests", "value": 500000 }]
}
```